Turning a meeting transcript into structured notes is the job of one sample skill in Anthropic's create-cowork-plugin templates (cowork-plugin-management plugin, knowledge-work-plugins repository). Claude is instructed to read the user's transcript and cover Attendees, a Summary of 2-3 sentences, Key Decisions as a numbered list, Action Items as a table with Owner, Task and Due Date columns, and Open Questions for anything unresolved. The output is a new file that takes the transcript's name plus `-notes`. The skill giving these instructions is `meeting-notes`.